**Q: Does Windsor.ai for Organic Traffic come with an agent for bigger investigations that touch several data sources? I thought I saw one mentioned.**

You did. The Windsor.ai for Organic Traffic plugin in the Claude marketplace includes an agent named `organic-traffic-analyst`. It is described as an organic search and SEO analyst for Windsor.ai, meant for multi-step work. Its range covers Google Search Console, Google Analytics 4 (GA4), Google Business Profile, Bing Webmaster Tools, PageSpeed Insights and the SEO tools. It sits alongside the plugin's six skills and its slash commands, such as `/seo-report` and `/find-traffic-drop`.